Several AI tools have appeared on the computers at the architecture firm where Tomás is office manager, and he treats them as interchangeable, sending any job to whichever one is open. Some results are good, some are poor, and he can't predict which he will get. The idea that addresses this is Platform Awareness, a component of the Delegation competency taught in Claude Academy's AI Fluency Framework Foundations course. Delegation is deciding what to do yourself, what to do with AI and what to let AI handle. Platform Awareness means knowing what different AI systems can do, and it covers their limitations as well as their capabilities. For Tomás, that means learning both sides for each system the firm uses, what it is able to do and where it falls short, so that this knowledge informs which work he hands over.